An equipment rental yard owner, Gus, wants to find builders who are about to need machines. For trades and construction leads, the lead-finder skill in Anthropic's Small Business plugin points its web research at three places: contractor license databases, permit filings, and builder association rosters. The skill singles out one kind of record, stating that "Permit and license filings are the most underrated source for trades." It gives three reasons. The filings are public, they are dated, and a filing is itself a buying signal, meaning a sign that the company may be ready to purchase. For Gus, a permit record supplies both the name of a contractor and a dated indication of activity, and he needs no paid data provider to reach it.